**`UnauthorizedException` in Java, `AuthenticationException` in PHP**

`UnauthorizedException` (Java SDK, package `com.anthropic.errors`) and `AuthenticationException` (PHP SDK, namespace `Anthropic\Core\Exceptions`) both represent a 401 from the Claude API. That is the only single-status class whose name differs between the two SDKs. The others are shared:

| Class | Status |
| --- | --- |
| `BadRequestException` | 400 |
| `PermissionDeniedException` | 403 |
| `NotFoundException` | 404 |
| `ConflictException` | 409 |
| `ContentTooLargeException` | 413 |
| `UnprocessableEntityException` | 422 |
| `RateLimitException` | 429 |
| `GatewayTimeoutException` | 504 |
| `OverloadedException` | 529 |